**A note to a new teammate who will write Claude prompts**

Welcome. You asked why the prompt you drafted for our Claude API code-repair tool came back with a line crossed out, so here is the reasoning.

The line was "think step by step." Our requests use thinking, meaning Claude works through the problem before it replies, and that already does what the line asks for. Begin every new prompt without it.

You will sometimes get an answer that feels thin, such as a patch that fixes the symptom and misses the cause. Resist adding instructions right away. Raise effort, the setting for how many tokens Claude spends on the whole response, and run the case again. If the result is still shallow, that is the time to steer the thinking from the prompt.

It also helps to know which of our features thinking serves. Code repair is a good fit, and so are the log analysis and the agent that runs our build tools, because in each one the answer depends on steps. Math belongs in the same group. The feature that tags a ticket as "bug" or "request" is different. A short label or a lookup gains little from thinking, and Claude thinks little about those, so brief thinking there is no cause for alarm.

One last trap caught me in my first month. I asked about an internal library that Claude had never seen and expected more thinking to fix the answer. Thinking adds no facts that Claude lacks, so it could not fill that gap.